**We have a node pool with spare capacity that serves a few internal apps. Can I let the `runc` sandboxes for self-hosted Claude Managed Agents share it?**

You can't. Sandboxes under `runc`, the standard container runtime, need nodes that run sandboxes and nothing else. Agents' commands share the node's kernel there, so a kernel flaw can expose every pod on the node. Reserve each sandbox node by giving it both a label and a taint:

```text
label: cma.anthropic.com/sandbox-node=true
taint: cma.anthropic.com/sandbox-node=true:NoSchedule
```

The taint keeps other pods off the node. The label is what the `nodeSelector` of the `runc` RuntimeClass matches, and that class also tolerates the taint so that sandbox pods can be scheduled there.